A Model Context Protocol (MCP) feature that appears in the Current specification revision and is not planned for removal carries a simple expectation: build it as its normative requirements describe. The state name for such a feature is Active. SEP-2596, created on 2026-04-17, defines the term and places every specification feature in exactly one state, so a feature that is not Active is either Deprecated or Removed.